**I've used plenty of template systems, and they usually force your request into the closest match. Is Claude told to just guess a format when Anthropic's internal-comms skill has no guideline that fits?**

No, the instruction is to ask. The internal-comms skill in Anthropic's GitHub repository anthropics/skills has Claude identify the communication type and then load a matching guideline file from its `examples/` directory. For the case where nothing fits, the skill says: "If the communication type doesn't match any existing guideline, ask for clarification or more context about the desired format." The existing guidelines cover 3P updates (Progress, Plans, Problems), company-wide newsletters and answers to frequently asked questions, plus `examples/general-comms.md` for anything else that doesn't explicitly match those three. When none of the guidelines matches, Claude is directed to come back to you about the format you want.